**Q: Thirty-odd charts sounds like a lot for one report. Surely the initiating-coverage skill picks the best handful for the final document?**

It uses every one. In the initiating-coverage skill from Anthropic's financial-services repository, Task 4 (Chart Generation) creates 25-35 charts, and Task 5 (Report Assembly) embeds all of them in the final DOCX report. The stated reason is visual density, with a target of about one chart per 200-300 words. Optional charts count too, so if Task 4 goes beyond the 25 required charts and produces 30, Task 5 is meant to place all 30 in the report.